# Code Review: A Shell Script That Checks a File on the Claude API

The script under review looks up one file through List Files (`GET /v1/files`), using the `ids[]` query parameter to restrict results to the given ID.

```bash
[ ${#FILE_ID} -eq 29 ] || exit 1

curl -g "https://api.anthropic.com/v1/files?ids[]=$FILE_ID&limit=1" \
    -H 'anthropic-version: 2026-10-21' \
    -H "Authorization: Bearer $ANTHROPIC_API_KEY" && echo "found"
```

**Drop the length check.** The value 29 was taken from one ID, `file_011CNha8iCJcU1wXNR6q4V8w`. A file `id` is a unique object identifier whose format and length may change over time, so this test could reject a valid ID later.

**Remove `limit=1`.** A request with `ids[]` cannot also use `limit` or `page`, because they are mutually exclusive. Paging would serve no purpose here anyway: an `ids[]` lookup always yields a single page with `next_page` set to null.

**Inspect `data` before printing "found".** The endpoint silently omits any ID that does not resolve to a visible file, a deleted file included. A completed request says nothing about whether the file was in the result.

The revised version counts the returned FileMetadata objects with `jq`:

```bash
COUNT=$(curl -sg "https://api.anthropic.com/v1/files?ids[]=$FILE_ID" \
    -H 'anthropic-version: 2026-10-21' \
    -H "Authorization: Bearer $ANTHROPIC_API_KEY" | jq '.data | length')

[ "$COUNT" -eq 1 ] && echo "found"
```

The host `api.anthropic.com`, the `anthropic-version: 2026-10-21` header and the bearer token from `$ANTHROPIC_API_KEY` were already correct. If the script grows to check many files, keep each request within 100 IDs after de-duplication.